**Splitting the bill and capping the spread**

Olga administers her company's Claude Platform spending. A team runs a planning agent that launches many parallel helpers. She sees a single total, can't tell what the planner cost compared with the helpers, and worries that a broad question could launch far too many of them.

Claude Managed Agents (beta `managed-agents-2026-04-01`) addresses both concerns in a multiagent session. Each worker instance runs in its own session thread, and each thread can be metered through its typed per-thread cumulative usage. Reading `usage.list_cost` for every thread attributes cost to the orchestrator and to each worker.

For fan-out, meaning the orchestrator spreading work across many workers, a session budget serves as the guardrail. The budget's amount is in cents, so "500" is $5. Olga asks the team to report per-thread costs and set a session budget.